**I assumed creating a memory at an existing path would overwrite it, like writing a file. Instead I got a 409. What's going on?**

Create doesn't overwrite in Claude Managed Agents (beta). `POST /v1/memory_stores/{memory_store_id}/memories` (CreateMemory, exposed in the SDK as `memories.create`) makes a new memory, a text document inside a memory store, at the `path` you give. When another memory already occupies that path, the response is `409` with `memory_path_conflict_error`.

The error includes `conflicting_memory_id`, the ID of the memory that holds the path. If you meant to replace its text, pass that ID to the update endpoint, `POST /v1/memory_stores/{memory_store_id}/memories/{memory_id}`, with the new `content`. If you meant to keep both documents, create the new one at a different `path`.